**I've been keeping my tool descriptions to a few words since the schema already lists the arguments. Good idea?**

Go the other way. For a custom tool in the Claude Messages API, the `description` should be as detailed as possible. The more information the model has about what the tool is and how to use it, the better it performs. The field is technically optional, yet it is strongly recommended. Overlap with the schema is also useful: natural language in the description can reinforce important aspects of the tool's `input_schema`, the JSON schema that defines the input. For a stock price tool, that could mean saying in words that the input is a ticker symbol such as AAPL, even though the schema says so too.